**Worked example: re-estimating a nightly extraction job for Claude Haiku 5.5**

A team extracts fields from 5,000 invoices each night through the Claude API. On Claude Haiku 4.5, each request averaged 4,000 input tokens, for a nightly total of 20,000,000. The team wants to know what that total becomes on Claude Haiku 5.5 with the prompts unchanged.

*Step 1: identify what differs.* The tokenizer, which converts text into the tokens that a model counts, is different. Claude Haiku 5.5 shares the newer tokenizer of Claude 4.7 and later models instead of the one in Claude Haiku 4.5. Measurements taken on Claude Haiku 4.5 therefore don't carry over.

*Step 2: make a rough estimate.* On Claude Haiku 5.5, as on every model with the newer tokenizer, a given input yields approximately 30 percent more tokens than on Claude Haiku 4.5.

| Quantity | Claude Haiku 4.5 (measured) | Claude Haiku 5.5 (estimated) |
| --- | --- | --- |
| Input tokens per request | 4,000 | about 5,200 |
| Input tokens per night | 20,000,000 | about 26,000,000 |

*Step 3: replace the estimate with a count.* The right-hand column is a planning figure only. How much a text grows depends on what it contains, so these invoices may land above or below 30 percent. The team recounts a representative set of its real prompts for Claude Haiku 5.5 and uses those results.

*Step 4: update what depends on the count.* The cost estimate is rebuilt from the recounted totals. The team also revisits `max_tokens`, the limit on output tokens. The old value is still accepted, but it was chosen under the earlier tokenizer, and on Claude Haiku 5.5 thinking tokens count toward it as well.